A wedding photographer keeps hearing from couples that his gallery site takes ages to open and is awkward to use on a phone. He wants a list of likely culprits before he pays a developer.

Anthropic's marketing plugin, in the anthropics/knowledge-work-plugins repository, has a `/seo-audit` skill whose technical checklist addresses both complaints. Under page speed, the skill has Claude identify slow-loading pages and their likely causes, and it names three: large images, render-blocking scripts and excessive redirects. Under mobile-friendliness, it assesses four things: responsive design, tap targets, font sizes and viewport configuration.

Both checks appear because the skill counts them among the technical foundations that affect crawlability and rankings. The photographer runs `/seo-audit` with his domain and asks for a technical SEO check, the audit type that covers crawlability, speed, structured data and infrastructure issues.